**Q: What comes back at the top level from a Glean search call, besides the hits themselves?**

The enterprise-search skill's API reference in anthropics/claude-tag-plugins lists seven fields in a Glean `/rest/api/v1/search` response. The hits are in `results`, an array ranked best-first. Alongside them is a search-level `trackingToken` and a `requestID`, which is for correlating server logs. Paging information arrives as `cursor`, the token for the next page, and `hasMoreResults`, a boolean that says whether another page exists. `backendTimeMillis` reports server processing time. The last field, `facetResults`, holds facet bucket counts; real Glean returns it, and it is optional on other backends.